Two years of daily ridership exports from a bike rental business have landed on Yuki's desk. The dates come in mixed formats, a few values look impossibly high, and her manager wants to see trends by month and by station. She doesn't want to work in a terminal.

Claude Cowork covers the whole job. It uses the same agentic architecture as Claude Code with no terminal required, and it is available on paid Claude plans. Cowork can clean, transform, and process datasets. It can run statistical analysis on data files, including outlier detection, cross-tabulation, and time-series analysis. It can also generate charts from the data.

Yuki describes one task: clean the exports, flag outliers, cross-tabulate rides by station and month, run a time-series analysis, and chart the results. Code that Claude writes runs in an isolated environment on Anthropic's servers.